A podcast producer really does need Claude to remove old recordings from her drive, so a look-but-don't-touch tool is not enough. She wants to be asked before each file disappears.

For a local MCP server that ships write or delete tools, the security reference of the `build-mcpb` skill, in Anthropic's `mcp-server-dev` plugin, suggests considering explicit confirmation so that the user approves each destructive call. It names two routes. One is elicitation, documented in the `build-mcp-server` skill's `references/elicitation.md`. The other is a confirmation widget from the `build-mcp-app` skill, which adds interactive UI such as confirm dialogs rendered inline in chat and works on MCPB bundles as well as remote servers.

The concern behind it is that tool inputs are untrusted: the reference warns that a prompt-injected web page can make Claude call `delete_file` with an unintended path.